Some tournaments go straight to a knockout, while others begin with a group stage and its tables and only then move on to the knockout. Both layouts can be requested from Claude through Tournament Bracket Maker, a plugin in the Claude marketplace that turns the teams or players a user supplies into a bracket to print in either of these two forms.